An intern at a translation agency has been handed a machine learning side project and worries that he must memorize special syntax before he can do anything. With the Hugging Face Skills plugin he can ask in plain sentences, because its skills can be invoked with natural language prompts in Claude Code. The plugin's marketplace listing gives four examples:

```
Train a model on my dataset using SFT
Create a new dataset for instruction tuning
Run evaluations on my model and update the model card
Query this Hugging Face dataset with SQL
```

The examples span training, dataset creation, evaluation and SQL querying, with SFT being one of the training methods the plugin covers. If his first task is to assemble data, he would type "Create a new dataset for instruction tuning". Once a model exists, the prompt about evaluations and the model card applies.